`match block.type` is the Python pattern for reading a Claude API response that mixes thinking, tool calls and text. Below, it handles a manual interleaved-thinking request (thinking between tool calls, with a token budget) to Claude Sonnet 4.6, where the beta header is deprecated. Two tools are offered, `calculator` and `database_query`.

```python
import anthropic

client = anthropic.Anthropic()

calculator_tool = {
    "name": "calculator",
    "description": "Perform arithmetic calculations.",
    "input_schema": {
        "type": "object",
        "properties": {
            "expression": {
                "type": "string",
                "description": "The math expression to evaluate.",
            }
        },
        "required": ["expression"],
    },
}

database_tool = {
    "name": "database_query",
    "description": "Query the product database.",
    "input_schema": {
        "type": "object",
        "properties": {
            "query": {"type": "string", "description": "The database query."}
        },
        "required": ["query"],
    },
}

response = client.beta.messages.create(
    model="claude-sonnet-4-6",
    max_tokens=16000,
    thinking={"type": "enabled", "budget_tokens": 10000},
    tools=[calculator_tool, database_tool],
    messages=[
        {
            "role": "user",
            "content": "What's the total revenue if we sold 150 units of product A at $50 each?",
        }
    ],
    betas=["interleaved-thinking-2025-05-14"],
)

for block in response.content:
    match block.type:
        case "thinking":
            print(f"Thinking: {block.thinking}")
        case "tool_use":
            print(f"Tool call: {block.name}({block.input})")
        case "text":
            print(f"Response: {block.text}")
```